**Where Team and Enterprise members see usage-credits spend**

A Team or Enterprise member who wants to check usage-credits spend from inside Claude Code can find it in a dedicated row. A capped row is displayed at 0% even when nothing has been spent yet. The command that displays this is `/usage`, and both behaviors were introduced by Claude Code version 2.1.236 on August 19, 2026.